**What does `type` on an attachment tell me to do?**

*Just started. List project attachments gives every item a `type`. Is it informational, or does my code need it?*

Your code needs it, because it decides which endpoint serves the content. The Compliance API for Claude Enterprise uses two values. `project_file` is a file upload, fetched through Download file content. `project_doc` is a plain-text document, fetched through Get project document content. One page can mix both, so make the choice for each entry. A Python sketch, where `page` is the parsed response:

```python
files, docs = [], []
for entry in page["data"]:
    if entry["type"] == "project_file":
        files.append(entry["id"])  # Download file content
    elif entry["type"] == "project_doc":
        docs.append(entry["id"])   # Get project document content
```